**Q: Which setting controls those interactive pages Claude builds and saves in Claude Desktop on 3P?**

Those pages are live artifacts, and the managed-configuration key is `liveArtifactsEnabled` ("Allow Live Artifacts"). It is a boolean available since version 18.57950.0, and it lets Claude save live artifacts on users' computers. One key covers all three places they get made: chats, tasks, and Code sessions.

With the key off, Claude can neither make a live artifact nor change one. Users see only a saved preview of each page, if a preview exists. Do not reach for `artifactsEnabled` here, because that key handles designs and slide decks and does not govern live artifacts.

```json
{ "liveArtifactsEnabled": false }
```